Searching for a "close" or "done" flag, the developer of a fitness-tracker backend can't see how to tell Claude that a long test run, acknowledged minutes ago, has finished.

Async tools on the Claude Messages API mark the end by leaving something out. The call became async when its first `tool_result` carried `status: "running"`. To end it, the application sends another `tool_result` block with the original call's `tool_use_id` and without `status: "running"`:

```json
{ "type": "tool_result", "tool_use_id": "toolu_01", "content": "227 passed, 1 failed: test_login" }
```

This block is the final result. If `status: "running"` were still on it, it would be a progress update and the call would stay open. The block goes in the next `user` message. If Claude has already ended its turn, the application sends it in a new `user` message, so the tool loop mustn't exit while a call is running. Claude Opus 4.8 and newer models support this.